The README of the IP Counsel Plugin (`ip-legal`) in Anthropic's claude-for-legal repository sets out the status of everything the plugin produces: "Every output is a draft for attorney review — cited, flagged, and gated — not a legal conclusion." It then divides the labor. The plugin reads the documents, applies the user's playbook, finds the issues and drafts the memo. A lawyer reviews that work, verifies it and makes the decision.